**How much of Deepgram's code does Claude actually write? I assume the big numbers come from some small side team.**

The headline figure comes from the team that Deepgram counts as its most productive. Anthropic's case study on Deepgram, the speech-model company, reports that its restaurant and drive-thru team ran roughly 95% Claude-written code. That share describes this one engineering group and is not given as a company-wide rate. The study also reports that one new hire shipped 40+ substantial pull requests in six weeks. Claude writing the code did not remove people from the process: according to the same study, every production change at Deepgram carried human sign-off, and every deliverable had one responsible human.